**Q: I'd rather write code than draft proposals. Can I contribute to MCP directly, or is it only spec text that they accept?**

Direct contribution is one of the ways to take part in the Model Context Protocol (MCP), and it isn't limited to spec text. The MCP contributing guide covers three targets: the specification, the SDKs, and tooling. For someone who prefers code, the SDKs and tooling are the natural fit, and the same guide applies if you later want to work on the specification.

The MCP roadmap, last updated 2026-11-16, lists contributing directly as its own route, alongside joining a Working Group or Interest Group, proposing or commenting on a Specification Enhancement Proposal (SEP), and starting an experimental extension. Start with the contributing guide for any of the three targets.